When too few workers in a round produce anything, further judge steps would be spent on nothing, so `/math-proof:siege` (math-proof plugin) stops. The measure is the sum of answered and partial queries on the final TOTAL line for the round's wave, taken after the single re-run and covering every stem of the wave. It is compared with a number that the bookkeeping script printed alongside its WAVE verdict; a smaller sum signals a systematic problem. Extra-query and commit waves are exempt, and screening verdicts are not held against the count. This check is the FLOOR rule.